**Which beta covers cost by tag beyond projects?**

Spend in Claude Enterprise is spread over projects, standalone chats, Claude Code sessions and Cowork sessions. Putting all of it under one label, for instance a cost code, is the job of a Usage and Cost Analytics API report that includes chat and session tags. Only eligible Claude Enterprise organizations can use it while it remains a beta feature. The header that identifies this beta is `analytics-usage-cost-2026-08-24`.